Refusals in Claude Managed Agents are turn-ending events. A refusal is a decline by a safety classifier, which is a different thing from Claude declining in its own words as ordinary text. Once a refusal happens, the turn in progress stops there and the session moves to idle. The `session.status_idle` event carries the report, and the turn counts as refused when its `stop_reason.type` or `stop_details.type` is `refusal`.